**If I remove a gateway from Claude Tag, does its connection disappear from the bundle too?**

No, the connection stays in its bundle, but it stops working. To remove a gateway, open the **Federated agent access** page, click **Remove** in the gateway's row of the **Gateways** table, and confirm with **Remove gateway**. This takes an organization Owner or an admin with full Claude Tag management permission.

Claude stops using the gateway at once. Until the gateway is registered again, a request through the leftover connection gets HTTP 403, and Claude reports this reason:

```
request blocked: this credential's audience isn't registered as a gateway for this organization
```

Retrying won't clear it. Registering the same address again does.